**Standing alert watch prompt for Claude Tag**

The standing alert watch is a Claude Tag routine that posts only changes. This Slack message is an example of setting one up:

```text
@Claude every two hours, check the alerting dashboard against its last state. For anything new, post when it started, what changed around then, and what to look at first.
```

Claude runs the comparison every two hours and investigates anything new. The message goes in the channel that receives the alerts, which requires a Monitoring connection such as Datadog, Sentry or PagerDuty.